At an auction house, a Claude agent prepares lot listings, and certain actions need a specialist's sign-off. When she steps out to a viewing, the C# dashboard freezes: no messages and no other requests appear until she returns.

The cause is the shape of the Claude Managed Agents event loop (C# SDK, under `client.Beta`). `Approve` is the developer's function that asks a person, and `Confirm` sends the answer:

```csharp
case BetaManagedAgentsAgentToolUseEvent call when permission == "ask":
    await Confirm(call.ID, Approve(call.Name, call.Input));
    break;
```

A loop that asks for approvals and runs tools inline like this answers one call at a time, and it reads nothing from the stream while it waits. Approvals and slow tools belong in their own tasks, so that `await foreach (var e in stream.Enumerate())` keeps reading. The client rules for Managed Agents async tools apply to that design too. When nobody is watching the run, `Approve` should deny.